At a small agency, Lena uses Claude Code with a key she generated in the Console. She wants a client's repository reviewed every night while she sleeps, tries the relevant slash command, and gets a puzzling reply about an Enterprise product:

```
/schedule is available with Claude for Enterprise — ask your admin about migrating from API-key access
```

Claude Code shows this message when `/schedule` is submitted with a Console API key or an Anthropic profile while feature-flag fetching is enabled. The command creates cloud scheduled tasks, saved jobs that run automatically in the cloud (research preview), and it requires a claude.ai subscription login.

The message names Enterprise, but scheduled tasks are available on Pro, Max, Ultra, Team and Enterprise plans. Lena should remove the API key, or switch off the profile, and use a claude.ai subscription login.